A ceiling on Claude usage can apply at three scopes: the whole organization, a single user, or a group. When the scope is a group, the limit goes to each member of that group. The ceiling binds immediately, and Anthropic recommends that admins know their usage baseline before putting one in place. Claude Enterprise calls these ceilings hard spend caps.